**Install command and prerequisites for math-proof?**

Install Anthropic's math-proof plugin from inside Claude Code with:

```
/plugin install math-proof@claude-plugins-official
```

The plugin needs Claude Code 2.1.280 or later. Its multi-agent skill, `/math-proof:siege`, has one more requirement: Python 3.7 or later, available on your PATH as either `python3` or `python`. No extra Python packages are needed. The Python requirement is stated only for `siege`, so the version of Claude Code is the software prerequisite listed for the lighter `/math-proof:solo` skill. After installing, the README also has you add an `"env"` block to your Claude Code settings file.